Late on a Friday, a freelance front-end developer learns that a client's booking page is failing. Her code also keeps drifting out of step with the database, and she wants to try a fix somewhere other than the main project before changing the tables.

The Supabase connector for Claude covers each of these needs through natural language commands, so she describes what she wants in ordinary sentences. It gives access to real-time logs for debugging the failure. It generates TypeScript types for her schema, so the code describes the same tables that the database holds. It creates and applies database migrations, the changes that alter a database's structure, and it manages development branches where she can work on the fix. She might begin by asking Claude to show the recent logs for the booking project.